**Claude Code exits immediately after sign-in on Claude for Government**

When the Claude Code command-line tool quits as soon as a Claude for Government user finishes signing in, check whether the product is enabled for the organization. That exit is what happens while it is disabled, and disabled is the starting state. A tenant administrator or organization owner enables it by opening the **Config** page, going to **Product availability**, and turning on the switch labeled **Claude Code**. The tool is in early access in Claude for Government.